The MCP Antitrust Policy tells participants how to react when a discussion goes wrong in a Model Context Protocol Project Meeting, that is, a project-related or sponsored meeting, conference call or other forum. If the discussion appears to violate the policy or the antitrust laws, they must protest against it. They must leave if it continues, and insist that the protest be noted in the minutes.